**How archiving shows up in a Bedrock memory store's timestamps**

Archiving a Claude memory store on Amazon Bedrock affects two timestamps. One records the moment of archiving and stays null for a store that has not been archived; that field is `archived_at`. The other records the store's most recent change and is also set by archiving, on the first occasion only; that field is `updated_at`. Both appear on every item returned by the beta List Memory Stores (Amazon Bedrock) endpoint.